**Can all production traffic switch models at once?**

For a heavy workload leaving Claude Sonnet 5.5, a staged move is the advised approach. It may look unnecessary, given that on the Claude API the rate limits of Claude Sonnet 5.5, custom ones included, are shared with Claude Sonnet 5.6. One limit isn't part of that sharing, however, and it is the reason to shift load step by step: Claude Sonnet 5.6 has a ramp limit of its own.